A developer on a warehouse inventory tool labels his new instruction package `Claude_Stock Checker` and asks a colleague whether that label is acceptable. It is not, for several reasons.

The label is the `name` field in the YAML frontmatter of an Agent Skill's `SKILL.md` file, and it has four rules:

* It has a maximum of 64 characters.
* It must contain only lowercase letters, numbers, and hyphens.
* It cannot contain XML tags.
* It cannot contain the reserved words `anthropic` or `claude`.

His label has capital letters, an underscore and a space. Lowercasing and hyphenating it to `claude-stock-checker` would still break a rule, because it contains a reserved word. This value satisfies all four:

```yaml
name: checking-stock
```

The frontmatter also requires a second field, `description`, alongside `name`.